A student studying for a coding exam feels that picking a vague code is a sign of giving up, and she spends time hunting for detail that a note doesn't contain. The `icd10-cm-skill` in Anthropic's Claude for Healthcare plugin takes the opposite view. When a note doesn't subtype a condition, the unspecified code (.9, .50, .909) is the *correct* code, and the skill says it "is not a fallback or a failure." Its examples:

- "Asthma" with no severity is J45.909.
- "Psoriatic arthritis" with no subtype is L40.50.
- "Type 2 diabetes" with no complication linked in the note is E11.9.
- "Hepatitis C" without documented chronicity is B19.20.

The reason is the skill's rule to code exactly what the note documents, never above it and never below it.